Lena's software company sells to customers on different clouds, and her code must retrieve Claude's tool-generated files in each environment. She expected to write four unrelated clients.

The Download File endpoint ends in the same path, `/v1/files/{file_id}/content`, in the curl examples for all four platforms, and each example sends `anthropic-version: 2026-10-21`. The base URL and the authentication differ:

- The Claude API uses `api.anthropic.com` with an Anthropic API key as the bearer token.
- Claude Platform on AWS uses `aws-external-anthropic.$AWS_REGION.api.aws` with AWS SigV4 signing and an `anthropic-workspace-id` header.
- Google Cloud (Anthropic managed) uses `claude.googleapis.com`, with the project and workspace in the URL and a gcloud access token as the bearer token.
- Microsoft Foundry uses `$ANTHROPIC_FOUNDRY_RESOURCE.services.ai.azure.com/anthropic` with an `api-key` header.

Lena writes one download function and makes the base URL and authentication configurable. Only files generated by a tool can be downloaded.